Server-side fallback and client-side fallback are the two approaches for retrying, on another model, a Messages API request that Claude Opus 5.6 refused. The server-side approach is in beta and available on supported platforms. The client-side approach uses the SDK middleware or retry logic that you write. Both draw on the same permitted fallback models: `claude-opus-4-8`, `claude-opus-5`, and `claude-opus-5-5`. For client-side fallback, fallback credit (beta) applies to those permitted models.